To save setup code, Ravi defined one list at module level in his multi-user web app and hands it to every conversation, editing it in place when someone changes a preference. Now one visitor's change is showing up in another visitor's chat.

The app uses message threads, the beta feature of the Anthropic Python SDK that keeps a conversation on the server. Objects passed to a thread aren't copied. Edits to them can reach later requests, including automatic resumes, the follow-up requests that continue a turn that stopped early. Each user should get their own thread and their own objects.

```python
def new_thread():
    return client.beta.messages.thread(
        model="claude-sonnet-5-6",
        max_tokens=1024,
        system="You are a support agent for Acme.",
    )
```

Ravi calls this once per user and builds any lists or dictionaries fresh for that user.